The Inference hooks admin page in Claude Enterprise sits under Data and privacy and includes a switch labeled "Enforce verdicts". Inference hooks send governed prompts to an AI security server for an allow or deny verdict before inference starts. Within a Claude Enterprise organization, the people who configure the feature are Owners and Primary Owners.